A margin of 0.3 inches on every side, with all content kept inside the slide's bounds, is the placement rule for company profile slides made with PptxGenJS under Anthropic's fsi-strip-profile skill. The rule is expressed in inches because PptxGenJS positions elements that way: a 4:3 slide spans x values from 0 (left edge) to 10 (right edge) and y values from 0 (top) to 7.5 (bottom). The skill lives in the investment-banking plugin of the anthropics/financial-services GitHub repository.